Claude Cowork users at Airtree all complete training on responsible AI use, according to Jackie Vullinghs, Partner at the venture capital firm. Airtree's IT and Security Manager adds ongoing guidance so that the firm meets its obligations to protect sensitive data. These measures sit alongside Airtree's requirement that a human review Cowork content before it is published or used for decision-making.